A financial analyst faces three chores: comparing a company with its peers after earnings, merging regional spreadsheets that never share a layout, and updating a budget in a way her controller can trace.

The finance sample tasks on Anthropic's Claude product overview page, shown on "Opus High," illustrate each one. In the first, Claude reads an earnings transcript and 10-Q, extracts guidance and KPIs, builds a comps table (a comparison against peer companies) for five peers in Excel, and puts it behind a PowerPoint slide.

In the second, Claude maps two differently shaped actuals exports, NA and EMEA, before consolidating them into one summary with three variances flagged.

In the third, Claude opens the headcount plan from Google Drive and re-phases the H2 budget in Excel, flagging every cell it touched.